Omar, a solutions consultant, rewrites each prep sheet Claude drafts because the layout differs from the one he likes, and he rereads every line since he can't tell which claims are shaky. Claude Cowork offers two simple practices for a better call prep draft. First, he drops an example he likes, such as a past sheet he was happy with, into the working folder that Claude reads from, and Claude matches its structure and voice. Second, he adds this line to his prompt:

```
flag anything you're not confident about
```

The flags tell him where to look first when he reviews the draft, so his checking starts with the points Claude marked as uncertain.